**Anatomy of `user.custom_tool_result`**

`user.custom_tool_result` carries three fields in addition to its `type` when it returns a custom tool's result to a Claude Managed Agents (beta) session. `custom_tool_use_id` holds the ID of the tool use being answered, `content` is an array with the result, and `is_error` is a boolean.

```json
{
  "type": "user.custom_tool_result",
  "custom_tool_use_id": "sevt_abc123",
  "content": [{ "type": "text", "text": "Result data" }],
  "is_error": false
}
```

Tool-result events such as this one are not accepted in `initial_events` when a session is created.